# Exercise: fill four gaps in a Claude Managed Agents client (Python)

A weather bot is being ported from the Claude Agent SDK, where this tool was exposed in `mcp_servers` through `create_sdk_mcp_server("weather", "1.0", tools=[get_weather])`:

```python
@tool("get_weather", "Get the current weather for a city.", {"city": str})
async def get_weather(args: dict) -> dict: ...
```

The target is Claude Managed Agents (beta, header `managed-agents-2026-04-01`; on Amazon Bedrock parts of the migration don't apply as written). Answer before reading on.

1. What goes in the agent's `tools` list?
2. What does a session need besides the agent reference?
3. How does the tool's output get back to the agent?
4. When should the event loop end?

**Answer 1.** A custom entry, with `{"city": str}` rewritten as JSON Schema:

```python
{"type": "custom", "name": "get_weather",
 "description": "Get the current weather for a city.",
 "input_schema": {"type": "object",
                  "properties": {"city": {"type": "string"}},
                  "required": ["city"]}}
```

**Answer 2.** An `environment_id`. One option is a cloud environment made with `client.beta.environments.create(name="weather-env", config={"type": "cloud", "networking": {"type": "limited", "allow_package_managers": True}})`.

**Answer 3.** A `user.custom_tool_result` event. Arguments arrive in `event.input`, and `custom_tool_use_id` echoes the `id` of the request event. Here `get_weather(city: str)` is a plain function that returns a string:

```python
case "agent.custom_tool_use":
    result = get_weather(**event.input)
    client.beta.sessions.events.send(
        session.id,
        events=[{"type": "user.custom_tool_result",
                 "custom_tool_use_id": event.id,
                 "content": [{"type": "text", "text": result}]}],
    )
```

**Answer 4.** On `session.status_idle`, provided `event.stop_reason and event.stop_reason.type == "end_turn"` holds. The loop lives inside `with client.beta.sessions.events.stream(session.id) as stream:`, which opens before the `user.message` is sent, and it prints `agent.message` events by joining their `text` blocks.